**A response still arrives, and polling is an extra path (MCP tasks)**

When a Model Context Protocol request is run as a task under the experimental design of the `2025-11-25` specification, the normal response is not taken away; it still comes eventually. The sender gains a second way to obtain the result, by polling for it. This holds because the design layers metadata onto requests that already exist and introduces no separate model of execution. The decision is explained in SEP-1686 (Tasks), a proposal from 2025-10-20 that is now kept as a historical record, with the current specification as the authority.